**Self-Check: Guideline or Process Step?**

A prompt for Claude may contain output quality guidelines, which describe the finished response, or process steps, which tell Claude what to do on the way to it. These questions use examples from the Claude Academy course Building with the Claude API.

**1. A short story prompt says that the story must stay under 1,000 words, contain a clear action revealing the character's talent, and have at least one supporting character. Which type is this?**
These are output quality guidelines. Each of the three can be checked against the completed story.

**2. Another version asks Claude first to brainstorm three talents that would create dramatic tension, then to pick the most interesting one. Which type is this, and what follows?**
These are process steps. The third step is to outline a pivotal scene that reveals the talent, and the fourth is to brainstorm supporting character types that could increase the impact.

**3. Both story prompts mention supporting characters. How do they differ?**
The guideline requires at least one in the final story. The step asks Claude to brainstorm types of supporting character instead of going directly to writing.

**4. What six guidelines were added to the meal planning prompt?**
They asked Claude to include an accurate daily calorie amount, to show protein, fat and carb amounts, to specify when to eat each meal, to use only foods that fit restrictions, to list all portion sizes in grams, and to keep the plan budget-friendly if that was mentioned.

**5. How did the meal planning prompt's evaluation score change?**
It was 3.92 before the guidelines and 7.86 after them, which is more than double. The gain came simply from telling Claude exactly what elements to include.